Sometimes one repository needs a deeper or lighter Claude Code Review pass than the rest of the organization. On the Claude Ship page in Organization settings on claude.ai, an Owner or Claude Ship admin clicks **Edit** on that repository's row and picks a **Review level**; the choice is stored the moment it is selected and governs reviews that begin afterward. Returning the repository to the organization-wide level means choosing the first entry in the list, **Default**.